**Worked Example: A Pull Request Under Bito's AI Code Review Agent**

Suppose an engineer opens a pull request, a proposed set of code changes, on a team that uses Bito's AI Code Review Agent. This agent was Bito's first innovation, ahead of more advanced tools such as Bito Wingman, the coding agent that CEO Amar Goel says "understands complex commands and acts on your behalf." Goel's claim for the reviewer is that it "completes a detailed code review like a human." Anthropic's case study on Bito describes what the review involves.

1. **Analysis.** The agent relies on Claude's extensive context window to examine the diffs (the changed lines), the relationships between files and the architectural patterns in the pull request.
2. **Findings.** It produces semantic feedback on code quality, points out anti-patterns and flags potential security flaws.
3. **Delivery.** Its suggestions appear as comments within the pull request and the team's Git workflows, where the engineer can consider them.

One customer's first month shows the scale of Bito's review work. On-Board Data Systems (OBDS), a developer of aircraft software, found 473 issues across 136,500 lines of reviewed code in that period, according to the case study. Of the suggestions Bito made, 22% were accepted by the OBDS team with no modification.

For the effect on the whole cycle, Goel cited feedback from companies like PubMatic, Gainsight and Privado. On that basis he said Bito's AI tooling made pull request cycles 89% faster, or 1/10th the time from open to merge, and brought 34% fewer regressions.